Anthropic account teams take requests to approve a user profile for Enterprise Frontier Safeguards (EFS) when that one profile is to cover a whole application on Claude Platform. They are also who to ask when following up on an approval that is in progress. An organization that has no account team contacts the Anthropic sales team instead, at https://claude.com/contact-sales.